**Q: I've just been made the admin for our company's Claude deployment. Is there one place that gathers the admin material, or do I have to hunt around?**

Start at the "Set up and govern Claude" page on Claude Academy (academy.claude.com/products/claude/setup). It collects admin resources for rolling Claude out to an organization and covers four areas: identity, governance, spend, and enablement. Its "Start here" group points to the enterprise admin guide, a self-paced course on rollout decisions, and resources on champions, structured training, and Anthropic's courses. Below that you'll find further guides and a reference list of Help Center articles on topics such as single sign-on (SSO), provisioning, audit logs, and Enterprise billing.